A woman who runs a two-person landscaping company faces two separate chores: working out what to pay the federal government this quarter, and sorting out paperwork for the contractors she paid. The tax-season-organizer skill covers both. It is part of Anthropic's Small Business plugin, kept in the anthropics/knowledge-work-plugins GitHub repository, and it defines a document format for each of two paths. Path 1 is a quarterly estimated tax summary. Path 2 is a 1099 prep package, a list of contractors and related forms prepared for her accountant.

The skill has both documents open with the not-tax-advice line in the header itself, not just in chat, so the warning is part of the document she hands over. The plugin states that it does not provide tax advice and that its outputs should be reviewed by the owner and, where appropriate, a qualified professional.